To make Claude answer with JSON of a fixed shape over plain HTTP, add a schema to the body sent to `POST https://api.anthropic.com/v1/messages`:

```json
{
  "model": "claude-opus-5-6",
  "max_tokens": 1024,
  "messages": [
    {"role": "user", "content": "Extract the name and email: John Smith (john@example.com)"}
  ],
  "output_config": {
    "format": {
      "type": "json_schema",
      "schema": {
        "type": "object",
        "properties": {
          "name": {"type": "string"},
          "email": {"type": "string"}
        },
        "required": ["name", "email"],
        "additionalProperties": false
      }
    }
  }
}
```

The schema sits in `output_config.format`, whose `type` is `"json_schema"`. Developers who use an SDK helper do not write this field by hand, since the helper sets it and converts the reply into their type. The feature is JSON outputs, part of structured outputs.